A desktop support manager at a call center wants control over how long a sign-in to Claude Desktop lasts. Her current method is a calendar reminder that asks agents to sign out and back in by hand, and she would like a setting that she can push to every machine.

Claude Desktop's managed configuration has one. Version 1.14271.0, released on 2026-06-18, added `inferenceSessionLifetimeSec`, an integer key for the sign-in session lifetime. With MDM, which deploys settings through a plist or the registry, she uses that exact key name. Without MDM, she writes it in JSON, either in a local file or in bootstrap remote configuration, as `sessionLifetimeSec` directly under `inference`:

```json
{
  "inference": {
    "sessionLifetimeSec": "<integer>"
  }
}
```

She replaces the placeholder with a whole number. The key first shipped in v1.14271.0, so devices need that version or later.